**Questions and Answers on Structuring a Finished Proof in math-olympiad**

These answers follow the Presentation Pass Prompt and LaTeX template of the math-olympiad skill in Anthropic's claude-plugins-official repository, which govern how a verified proof is written up.

*What comes first on the page?*
A Problem section restates the problem exactly, without paraphrase. The Solution section then opens with a theorem giving the full result. A yes/no answer or a specific value is stated there, up front.

*How is the argument sequenced?*
The main statement leads, the single idea that makes it work follows, and the details come last. The prompt says there is almost always exactly one genuinely clever step. Isolating it makes everything else obviously routine by contrast.

*Which lemmas get their own statement?*
A lemma stays standalone if it is used twice, or if its statement alone clarifies the structure, even when its proof is one line. One that is used once with a proof of 3 lines or fewer is inlined. Standalone lemmas carry descriptive names: "Combinatorial dimension bound", not "Lemma 2".

*Where do standalone lemmas go?*
The template places reused or structurally load-bearing lemmas before the main proof.

*How are steps labeled?*
Each step is numbered, named and set in bold, as in "Step 3: Fourier inversion and translation invariance." Reductions are signposted explicitly, for instance with "We are reduced to showing that…".

*How does the proof end?*
A Conclusion step of one or two sentences makes the contradiction, the close of the induction or the final computation land visibly.

*What standard should the result meet?*
A strong grad student should be able to rebuild every suppressed detail, and a professor should be able to skim only the step names and nod.